Before anything starts in the cluster behind a freight-elevator inspection app, its developer wants a plain file that shows exactly which container images would run.

For the Claude Enterprise MCP tunnel stack, rendering the Helm chart produces that file without installing it. The command runs from the directory that holds `values.yaml` and uses the chart version and digest that the developer verified:

```bash
helm template mcp-tunnel \
  oci://us-docker.pkg.dev/anthropic-public-registry/charts/tunnel:<chart-version>@<chart-digest> \
  -n mcp-tunnel \
  -f values.yaml > rendered.yaml
```

The developer then reads `rendered.yaml` and confirms, for each `image` entry, that its digest is one already verified. One mismatch is legitimate: if the network has a forward proxy and the team built an image on top of a verified one for it, that image carries the team's own digest. What the chart gives is a reference deployment, and adapting it to the organization's security requirements is the team's responsibility.